**Q: I heard the C++/CLI wrapper in the Zoom plugin's Windows Video SDK guide already implements every delegate callback and keeps the garbage collector from collecting its managed object. Is that true?**

Yes, the guide's review says so. The "UI Integration Guide for Zoom Video SDK Windows" in Anthropic's knowledge-work-plugins repository credits ZoomVideoSDK.Wrapper, the layer that lets C# apps use the native SDK, with a `SimpleNativeHandler` that implements all 80+ delegate callbacks and with `gcroot<T^>` usage that prevents GC collection. It also praises the finalizer-plus-destructor cleanup pattern, status messages for all operations, and a `StopVideoPreview` that cleans up its handler. For YUV conversion the wrapper uses `LockBits`, which the guide calls 100x faster than `SetPixel`.